A podcast hosting service lets agents push to a shared release branch that holds months of commits. A developer worries that an agent might overwrite it and searches the agent server's settings for a switch that forbids rewriting history.

On self-hosted Claude Managed Agents, that protection has to come from the Git host. Agents can force push to any branch that the operator allows, and a force push can erase the branch's history. Only the Git host can block a force push.

The server setting `git.allowed_push_refs` decides which branches agents can push to, but a branch on that list is open to force pushes. The developer therefore protects the release branch, and any other important branch, on the Git host itself.